While reading through Anthropic's Claude for Financial Advisors repository, a security analyst spots what looks like a vulnerability. In the same sitting she finds a typo. Her instinct is to file both on the GitHub issue tracker.

Only the typo belongs there. The contributing guide for anthropics/claude-for-financial-advisors says that for security concerns, people should follow SECURITY.md instead of opening a GitHub issue. So she opens that file in the repository and follows what it says for the vulnerability.

For the typo, an ordinary GitHub issue is allowed, with a caveat about what to expect. The repository is published as a reference implementation and is not actively monitored, so her issue may not receive a response.